# Troubleshooting an Agent Skill that underperforms

An Agent Skill gives an agent task instructions through a `SKILL.md` file. The entries below match common symptoms to changes in that file. Reading the agent's execution traces, and not only its final outputs, helps identify which entry applies.

**The agent does work that has nothing to do with the request.**
The skill may be too comprehensive. When it covers a great deal, the agent struggles to find the relevant parts and can be drawn into unproductive paths by instructions meant for other tasks. Extra coverage of this kind can hurt more than it helps, so cut it.

**The agent wastes time among several tools.**
Look for a list of options presented as equals, such as "You can use pypdf, pdfplumber, PyMuPDF, or pdf2image..." Replace it with a single default and a brief alternative: pdfplumber for text extraction, and pdf2image with pytesseract for scanned PDFs that require OCR.

**The agent alters a step that has to run one way.**
Fragile operations, work where consistency matters and fixed sequences all call for prescriptive wording. For a database migration, give the command and rule out edits:

````markdown
Run exactly this sequence:

```bash
python scripts/migrate.py --verify --backup
```

Do not modify the command or add additional flags.
````

**The agent makes a mistake that you have to fix by hand.**
Add the correction to the skill's gotchas section, its list of environment-specific facts that run against reasonable assumptions. Doing this after each mistake is one of the most direct ways to improve a skill iteratively.